**Reading 0 and null in connector authentication counts**

A 0 means that credentialed requests or managed-token mint events (provisionings of a managed credential for a user) were seen and attributed, so both counts are filled in and this bucket simply had no users. A null has four possible causes: the day precedes 2026-07-01, for which nothing was backfilled; the organization lacks managed-auth reporting; the row allows no attribution; or no such requests or events occurred that day. These rules govern `individual_auth_distinct_user_count` and `managed_auth_distinct_user_count` from the Claude API's `GET /v1/organizations/analytics/connectors`, which Claude Enterprise organizations call with a `read:analytics` key.